**Decision guide: which Terraform resource type fits a Managed Agents need?**

The first question for the beta Anthropic Terraform provider is where the agents run.

**On Amazon Bedrock,** set `platform = "bedrock"` and use only the dedicated types. An agent is `anthropic_beta_bedrock_agent`, a memory store is `anthropic_beta_bedrock_memory_store`, and a memory is `anthropic_beta_bedrock_memory`.

**On the Claude API,** choose from the general Claude Managed Agents types:

| Need | Type |
| --- | --- |
| An agent | `anthropic_beta_agent` |
| An environment | `anthropic_beta_environment` |
| A vault | `anthropic_beta_vault` |
| A vault credential | `anthropic_beta_vault_credential` |
| A memory store | `anthropic_beta_memory_store` |
| A memory | `anthropic_beta_memory` |
| A deployment | `anthropic_beta_deployment` |
| A skill | `anthropic_skill` |

Anything missing from this table, including data sources, is listed on the Terraform Registry.

**If the need is a session,** no resource creates one. When sessions should start on a schedule, a deployment does that. When the application should start them, output the identifiers it needs. For an agent named `assistant` and an environment named `dev`:

```hcl
output "agent_id" { value = anthropic_beta_agent.assistant.id }
output "environment_id" { value = anthropic_beta_environment.dev.id }
```

**If the configuration carries prompts, memories or skills,** the choice of backend matters. System prompts, the content of memories and inline skill files are all written to Terraform state in plain text, so select a state backend with encryption and access control.